**Q: Experienced with EKS, never used gVisor on it. What must be in place before I install Claude Managed Agents sandboxes?**

Prepare three pieces:

1. **Controller.** Install the upstream Agent Sandbox controller with its extensions.
2. **Sandbox node group.** Install gVisor's `runsc` on the nodes and register it as a containerd handler named `runsc`. Both label and taint the group `cma.anthropic.com/sandbox-node=true`.
3. **Networking.** Use a CNI that enforces NetworkPolicy: the VPC CNI with network policy enabled, or Cilium.

The RuntimeClass comes from the `cma-sandboxes` Helm chart. Put this in its settings file, and the chart registers the `gvisor` RuntimeClass against the sandbox node group:

```yaml
platform: eks
```